The Melon plugin for Claude groups its tools for a user's personal music data under the prefix `mymusic_`, and there are six of them: `mymusic_get_recent_content`, `mymusic_get_playlists`, `mymusic_get_most_listened_songs`, `mymusic_get_liked_list`, `mymusic_get_fan_artists_with_temperature` and `mymusic_get_my_fan_artist_temperature_history`. Melon's Claude marketplace listing names discovering your listening habits as one of the things that the plugin offers.